**Q: Our models run through AWS. How do I point the Claude Security plugin's GitHub Action at Amazon Bedrock instead of an Anthropic API key?**

The action, `anthropics/claude-plugins-official/plugins/claude-security`, supports Bedrock with three workflow changes. Add `id-token: write` to `permissions`, put an `aws-actions/configure-aws-credentials@v4` sign-in step before the scan, and replace the `anthropic_api_key` input with `use_bedrock: "true"` and the Bedrock names of the Sonnet and Opus models. The variable `AWS_ROLE_TO_ASSUME` holds the ARN of an IAM role that you create for this job. Keep the action's other inputs as they are.

```yaml
      - uses: aws-actions/configure-aws-credentials@v4
        if: github.event.pull_request.head.repo.full_name == github.repository || !github.event.pull_request
        with:
          role-to-assume: ${{ vars.AWS_ROLE_TO_ASSUME }}
          aws-region: us-west-2
          # In the scheduled workflow: 21600.
          role-duration-seconds: 14400

      - id: claude-security
        uses: anthropics/claude-plugins-official/plugins/claude-security
        with:
          use_bedrock: "true"
          default_sonnet_model: us.anthropic.claude-sonnet-5
          default_opus_model: us.anthropic.claude-opus-4-8
```